To judge whether an enterprise agent does its job, Anthropic's forward deployed engineers collect real cases and record two things for each: what the agent will receive as input and what the work ought to produce as output. They call this collection a golden dataset. Building it is the subject of step 07, named "Create the evals," in the playbook that the forward deployed engineering (FDE) team shared in an article by Abby Sticha dated December 7, 2026.